A bike-share support agent built on Claude looks up dock availability mid-conversation. Its developer's test logger folds the lookup, its arguments and its answer into one nested object inside the assistant's message.

Evals built with `/claude-api build-eval` store each case as `traces/<id>_rep<k>.json`, a JSON list of turns. The call, the result and the final reply are separate entries. This trading-assistant sequence shows the pattern to copy:

```json
[
  {"role": "tool_call", "name": "get_quote",
   "content": "{\n  \"symbol\": \"AAPL\"\n}",
   "thinking": "Need the current price."},
  {"role": "tool_result", "content": "{\"price\": 187.42}"},
  {"role": "assistant", "content": "AAPL is trading at $187.42."}
]
```

Both the arguments and the result are strings in `content`, with escaped quotes, and are not nested JSON objects. The arguments are pretty-printed. The optional `thinking` field holds the extended thinking that preceded the turn. The logger should serialize each dock lookup's arguments and result to strings and emit one entry apiece.